Two authentication needs map to two different releases of Anthropic's TypeScript SDK for Amazon Bedrock. Using API keys became supported on 2026-04-01, with `@anthropic-ai/bedrock-sdk` 0.27.0. Bypassing local auth requirements on the Bedrock client became possible earlier, on 2025-05-15 in version 0.22.0, and the name of that feature is `skipAuth`.